**Q: `DATE_TRUNC` takes its arguments in a different order in BigQuery than in Postgres, right?**

Yes. According to the dialect reference in the sql-queries skill (Data Analyst plugin, anthropics/knowledge-work-plugins), PostgreSQL, Snowflake and Redshift put a quoted unit first, while BigQuery puts the column first and leaves the unit unquoted:

```sql
-- PostgreSQL, Snowflake, Redshift
DATE_TRUNC('month', created_at)

-- BigQuery
DATE_TRUNC(created_at, MONTH)
TIMESTAMP_TRUNC(created_at, HOUR)
```

Turning a date into text splits in a similar way. PostgreSQL and Snowflake share `TO_CHAR`, whereas BigQuery uses `FORMAT_DATE` or `FORMAT_TIMESTAMP`, with the format string first and percent-style codes:

```sql
-- PostgreSQL, Snowflake
TO_CHAR(created_at, 'YYYY-MM-DD')

-- BigQuery
FORMAT_DATE('%Y-%m-%d', date_column)
FORMAT_TIMESTAMP('%Y-%m-%d %H:%M:%S', ts_column)
```